**Q: I was looking for separate add and remove methods for Claude Tag Bundle plugins in the Python SDK. What should I call?**

Both operations go through `update`, which takes the Bundle ID and the complete list you want. That list replaces the existing one. If a fresh read shows only `plugin_01Hq3vX8kZcN2mB7pR4tY9wL`, this adds a second plugin:

```python
client = anthropic.Anthropic()

result = client.beta.organization.claude_tag.bundles.plugins.update(
    "capp_011CZkZjLP1cWxj5EtMmdgbq",
    plugin_ids=["plugin_01Hq3vX8kZcN2mB7pR4tY9wL", "plugin_01Mr2wP7sU3aJ8vX5cY6nS9t"],
)

print(result.plugin_ids)
```

To remove one, send the list without its ID. Anything omitted is removed from the Bundle, which gives Claude its tools in Slack. The response holds the new list in `plugin_ids`. You need `write:claude_tag` on an Enterprise Admin API key; the Claude Tag API is in beta, for Claude Enterprise organizations only.